With API key creation turned off, an Owner has no way to create an MCP tunnel's tokens, so turn it on before starting. Confirm as well that the organization is on the Enterprise plan, has an Owner, and is located in a supported region. The feature itself comes through a request to your Anthropic account team. This checklist forms the organization prerequisites for MCP tunnels in Claude Enterprise.